**Adaptive thinking: HIPAA status and applicable endpoint**

Adaptive thinking on Claude Platform is HIPAA eligible. It is the feature in which Claude determines for each request whether to think and how much. Both of its data handling statuses, HIPAA and zero data retention, apply to the `/v1/messages` endpoint. The zero data retention status also comes with restrictions for Covered Models.